Learners in a Spanish-reading app may submit articles from a few partner newspapers. When someone submits a link from elsewhere, the developer wants to show "that site isn't supported", and currently guesses by scanning the agent's apologetic reply for keywords.

Claude Managed Agents reports the refusal in a session event. When `web_fetch`, the tool that reads a URL, is called for an address outside its own domain list (`allowed_domains` or `blocked_domains` on its `configs` entry), the agent receives an error result. The `agent.tool_result` event has `is_error: true`, and its content names `url_not_allowed`.

The app can watch for an `agent.tool_result` event with both signs and then display its own message. The technique does not carry over to `web_search`, which silently omits results outside its list instead of returning an error.